**Adding a tool without releasing the plugin again**

Giving Claude users a new tool after a plugin has shipped doesn't require another plugin version. The developer adds the tool on the server side, and each Claude plugin pointing at that server picks it up, whether one plugin references it or several do. This holds for tools on a remote MCP server, the developer-built and developer-hosted service behind a plugin's MCP connector.